**Q: GJSON paths on failed `ant` calls: which flag?**

Use `--transform-error`. In the Anthropic CLI (`ant`), `--transform` takes a GJSON path and extracts fields from a successful Claude API response, and `--transform-error` does the matching job on an error response. A deliberately invalid agent ID is an easy way to try it:

```sh
ant beta:agents retrieve --agent-id bogus --transform-error error.message -r
```

The path `error.message` selects the message field of the error, and with `-r` you get the bare message. Check where you capture it from: `ant` 2.17.0 and later send the message to stderr, while earlier versions sent it to stdout. The method, URL and status of the failed request go to stderr in either case.